**What `AgentToolContext` provides to a tool call**

`AgentToolContext` is the setting in which a self-hosted Claude Managed Agents worker (beta) executes tool calls. It fixes the working directory, carries the path policy that the file tools (`read`, `write`, `edit`, `glob`, `grep`) follow, and is able to download the session's skills. `EnvironmentWorker` manages one automatically and passes it to a custom `tools` factory (Go: `ToolsFunc`). With the session tool runner, you create it yourself. Its path policy does not apply to `bash`.